**Q: I'm on Pro. Do I get three free ultrareviews every month, and do extra ones come out of my plan's normal usage?**

Neither. Ultrareview, the deep multi-agent cloud code review that Claude Code starts with `/code-review ultra`, is a premium feature billed against usage credits rather than your plan's included usage. Pro, Max, and Ultra plans each include 3 free runs, but that is a one-time allotment per account and it never refreshes. Once the three are spent, further reviews are billed as usage credits. Team and Enterprise plans include no free runs at all, and each review is billed to the organization. Ultrareview is a research preview, so its pricing may change.